**Q: The triage is basically a summary of a letter the other side sent us, so I figured I could forward it to our business lead or attach it to the insurance tender as is. Any problem with that?**

Yes, and the template warns against both. The triage written by the `/demand-received` skill in the claude-for-legal litigation-legal plugin carries a privilege-inheritance notice. It says the document records the first-pass merit read and response posture, which are attorney-client and/or work-product material. Distributing it beyond the privilege circle can waive protection over both the document and the reasoning inside it. The notice gives three examples: forwarding it to the business lead without marking, sharing it with the counterparty, and attaching it to an insurance tender without scrubbing. It advises storing the triage with privileged matter material.